**Which command in Claude's Legal plugin shows where a vendor agreement stands?**

Use this one:

```
/vendor-check
```

The marketplace listing for the Legal plugin, which is aimed at in-house legal teams, gives `/vendor-check` the job of checking vendor agreement status. Reviewing the terms of an agreement is a separate task with its own command: `/review-contract` goes through a contract clause by clause against the organization's configured negotiation playbook. For a question about the status of an agreement with a vendor, `/vendor-check` is the command to run. The listing says licensed attorneys should review all of the plugin's outputs.